# How to Set Up PulseAudio for the Zoom Video SDK on Linux

The Zoom plugin for Claude, kept at `partner-built/zoom-plugin` in the anthropics/knowledge-work-plugins GitHub repository, helps with planning, building and debugging Zoom integrations. Its video-sdk skill includes a Linux troubleshooting guide on PulseAudio, the audio software that the Zoom Video SDK for Linux depends on. According to that guide, the SDK requires PulseAudio for its raw audio functions, and audio raw data callbacks will not work on a system that lacks it. The steps below follow the guide's order.

## Step 1: Install the package

Run the update command first, then the install command:

```bash
sudo apt update
sudo apt install -y pulseaudio
```

## Step 2: Create the Zoom configuration file

The configuration lives in `~/.config/zoomus.conf`. Make the `~/.config` directory, then write a file that has a `[General]` section holding a single setting, `system.audio.type=default`:

```bash
mkdir -p ~/.config
cat > ~/.config/zoomus.conf << 'CONFIG'
[General]
system.audio.type=default
CONFIG
```

## Step 3: Start PulseAudio if it is not running

Starting is conditional. The guide joins a check and a start in one line, so that PulseAudio is launched only when the check finds no running instance:

```bash
pulseaudio --check || pulseaudio --start
```

After these three steps PulseAudio is installed, `zoomus.conf` is in place, and the program has been started unless it was already running.